**The Etsy shop link happens on MakeBox's side, not in the MakeBox for Etsy plugin. Correct?**

Correct. With MakeBox for Etsy, the plugin in the Claude plugin marketplace that covers Etsy SEO, listing creation, keyword research and shop management, a seller connects the Etsy shop in MakeBox. The plugin never handles that connection. What the seller does on the plugin side, after installing it, is sign in to MakeBox once. Codex users do this by going to Settings, Plugins, MCPs, makebox and selecting Authenticate.